**How many endpoints fall under the ZDR and HIPAA statuses for eager tool input streaming? One, several?**

One. The data handling terms for fine-grained tool streaming on Claude Platform name a single applicable endpoint, `/v1/messages`. Fine-grained tool streaming is what you get when a streaming request includes a user-defined tool with `eager_input_streaming` set to `true`: the tool's input reaches you in fragments as it's generated, unbuffered and unvalidated. On that endpoint the HIPAA status is Eligible. The zero data retention (ZDR) status is Eligible as well, with restrictions that apply to Covered Models. No other path is listed, so read these two statuses as statements about `/v1/messages` and nothing beyond it.